Trust between an Azure Kubernetes Service cluster and a user-assigned managed identity covers one specific service account under the cluster's OIDC issuer. When you establish it for Claude API Workload Identity Federation, do not use the app registration that represents the Claude API as the audience. Microsoft Entra expects its own fixed, unrelated value, `api://AzureADTokenExchange`, on incoming Kubernetes tokens. The object holding this trust is a federated credential. Here `$AKS_OIDC_ISSUER` is the cluster's issuer URL:

```bash
az identity federated-credential create \
  --resource-group <RESOURCE_GROUP> \
  --identity-name claude-inference-identity \
  --name claude-inference-aks \
  --issuer "$AKS_OIDC_ISSUER" \
  --subject system:serviceaccount:<namespace>:<service-account> \
  --audience api://AzureADTokenExchange
```